Anthropic managed and Google managed are the two services through which Google Cloud offers Claude. With Anthropic managed, Anthropic operates the Claude API and Google Cloud handles access. With Google managed, Google operates Claude models as part of Google Cloud's Agent Platform. Each service has its own setup, so confirm which of the two you have before you follow any setup steps.